Spring cleaning at a digital marketing agency means finding the Claude Console workspaces that used the fewest tokens last month. The developer's script downloads everything and sorts it locally.

That sort is unnecessary, because the Usage and Cost Analytics API returns ranked results. The metric in `order_by` ranks the rows over the whole requested range, with the largest on top unless told otherwise. Adding `order=asc` flips the ranking, which puts the lightest users first:

```text
GET /v1/organizations/analytics/usage?starting_at=2026-09-01T00:00:00Z&ending_at=2026-10-01T00:00:00Z&group_by[]=workspace_id&order_by=total_tokens&order=asc
```

On the usage endpoint, `total_tokens` is the default metric, and `output_tokens`, `uncached_input_tokens` and `requests` can rank rows too. The cost endpoint ranks by `amount` by default. Since the API is in beta, a direct request needs the `anthropic-beta: analytics-usage-cost-2026-08-24` header along with `anthropic-version`.